A household's estate plan may intend one thing while the titles and beneficiaries on its accounts say another. To surface such gaps, Claude for Financial Advisors compares the two row by row and returns a comparison table along with the mismatches sorted into categories. This job belongs to titling-compare. In the Claude Cowork plugin as a whole, Claude compares and presents information, and the advisor gives the advice.